**My box is a plain Linux VM with no cloud firewall and no security groups. How do I lock down the Agent Proxy without cutting off my own SSH?**

Use a host firewall such as nftables and give it the same inbound rules that Claude Code's self-hosted Agent Proxy (public beta) would get from a cloud firewall: the listener only from your runners' network or a TLS terminator, and SSH only from the network you connect from. A host firewall needs three more allowances: loopback, replies to outbound connections, and IPv6 neighbor discovery.

Load the rules before the proxy starts, and confirm that reloading the firewall service doesn't drop them. To avoid a lockout, keep your current SSH session open and test a new SSH connection before you close it.